**Is the sampling parameter rule for Claude Opus 5.6 only a concern for people on old models? I'm coming from a recent one.**

It applies whichever model you start from. A Claude Opus 5.6 request should omit `temperature`, `top_p` and `top_k`, because sending them can return a 400 error. The fix is to remove the fields from the Messages API request.

Look beyond your own call sites as well. A framework or gateway that adapts requests by model ID might not recognize `claude-opus-5-6` in your release, and it could then reject the ID or send settings that Claude Opus 5.6 rejects. Check that your release knows the model before you move traffic to it.